**Claude Tag spend limit**

A spend limit is a cap on how much of your organization's usage balance Claude Tag, the Claude app in Slack, can draw each billing period. You set it at `claude.ai/admin-settings/usage/claude-tag`, which is a different page than the main Claude Tag settings. Setting a limit doesn't fund the balance. On a Team plan, fund the usage balance first, or Claude won't respond in channels regardless of the limit.